All that a junior developer has received for his next task is a screenshot of a customer record screen and the instruction to build it in the team's Vaadin Flow application. He wonders whether Claude can work from a picture or needs a written specification. The `vaadin-form-layout` skill in the Vaadin Skills plugin accepts either. It builds the visual structure and layout of a form, an entity editor or a data-entry view in Vaadin Flow (Java), and it works from any spec source: a Figma URL, a screenshot, text or a prompt. His screenshot therefore counts as a valid starting point, and a Figma link or a few written sentences would have served as well. What the skill builds is the view's visual structure and layout.